Whether the workspace is fixed in advance or picked request by request is the difference between two kinds of Developer API key on Claude Platform. Picking per request means sending a workspace ID header with each Claude API call, which is how a key scoped to the organization is used. Fixing it in advance, so that resources in other workspaces are out of reach, is what a key scoped to a workspace does.